Users of Amara's command-line writing helper stare at a blank terminal until the whole reply arrives. She had considered adding a spinner, but what she wants is for the words to appear as Claude produces them.

Streaming in the `anthropic` Python library does this. A reference answer in the Claude Cookbook guide to retrieval augmented generation (RAG), published in July 2024, gave the method in two parts: call `client.messages.stream()`, then iterate over the `stream.text_stream` attribute in a for loop. With `stream` being the stream that comes from `client.messages.stream()`, the loop looks like this:

```python
for text in stream.text_stream:
    print(text)
```

Each pass through the loop hands Amara's program a piece of streamed text from Claude, which she can write to the terminal immediately instead of holding everything until the end.